**Freeing a seat reserved for someone who never accepted (Claude Enterprise)**

An invited contractor decides not to join your Claude Enterprise organization. If your plan has no seat pool, that open invitation costs you no capacity. If your plan has a finite seat pool, the invitation keeps a seat occupied until it expires or until you withdraw it. To get the seat back without waiting, list invites with the Admin API and withdraw the one that was never accepted. Its state is `pending`.